A sound designer delivers a set of chimes exported at 44100 Hz, and the developer of a Windows trivia app converts them without changing the rate before playing them into a session. The Zoom plugin's "Send Raw Audio" example, in anthropics/knowledge-work-plugins, lists this among the common issues when sending raw audio with the Zoom Video SDK on Windows: using 44100 Hz instead of 32000 Hz.

The SDK requires a sample rate of exactly 32000 Hz, and the `sampleRate` argument of `IZoomVideoSDKAudioSender::send()` must be 32000. The fix is to always use 32000 Hz, which in FFmpeg means the `-ar 32000` flag. The developer converts the chimes again:

```cmd
ffmpeg -i input.wav -f s16le -ar 32000 -ac 1 output.pcm
```